A bad argument passed to the Zoom Video SDK for Windows, such as a NULL pointer or a faulty HWND window handle, is worth suspecting when a call returns 7, which is Invalid_Parameter. Trouble loading a DLL shows up as 5, Load_Module_Error, and calls for confirming the DLLs exist; trouble unloading one shows up as 6, UnLoad_Module_Error. A failed memory allocation is reported as 4, Memory_Error, where system resources are the place to look. The Zoom plugin for Claude lists all four under `ZoomVideoSDKErrors` in its Windows troubleshooting guide.